**Sorting, screening and condensing text with Claude**

Many business systems receive more text than people can read. Anthropic publishes in-depth production guides in the Claude Platform documentation for five common use cases: ticket routing, customer support agents, content moderation, legal summarization and commerce agents. Three of them suit a project whose main job is to process incoming text, and each treats that text differently.

*Sorting.* A support ticket is a customer's request for help, and it has to reach the right destination. The ticket routing guide collects best practices for having Claude classify customer support tickets and route them, at scale. A software company whose inbox mixes billing questions with bug reports would begin here.

*Screening.* Some text has to be judged before a product shows or keeps it. The content moderation guide describes techniques and best practices for content filtering with Claude, and for general content moderation as well. A recipe site that accepts reader comments is a typical reader of this guide.

*Condensing.* Long documents often hold a small amount of information that a reader needs. The legal summarization guide explains how Claude can summarize legal documents so that key information is extracted and research moves faster. A paralegal's stack of contracts is the kind of input it addresses.

To tell the three apart, ask what should come out. If the answer is a category and a destination for a ticket, read about ticket routing. If it is a filtering decision on a piece of content, read about content moderation. If it is a shorter account of a legal document with its key information drawn out, read about legal summarization.